**How much hand-holding does Claude Fable 5.1 need on a job that runs for a long time? I'm used to writing out every step of the method.**

Less than you may be used to. Claude Fable 5.1 can carry very long tasks with little direction on methodology, and it does this best when you have stated the goal clearly. A precise description of the outcome matters more than a step-by-step procedure.

One kind of guidance is still worth adding. On complex asynchronous workloads, where nobody is replying while the work runs, Claude Fable 5.1 benefits from a prompt nudge telling it not to end its turn until the work is done. A system prompt addition is the recommended place for that nudge.